**The 100-line threshold for Skill reference files**

The 100-line threshold tells the author of an Agent Skill when a reference file, meaning a supporting document linked from `SKILL.md`, needs a table of contents. Any file longer than 100 lines should have one at the top. With it in place, Claude sees the full scope of the available information even if it only previews the file with a partial read. From there Claude can read the file completely or go straight to the section that it needs.